**Header first, table below: the bottom-left financial quadrant**

A financial table placed at `x: 0.45, y: 4.1, w: 4.3, h: 3.0` (inches) with `slide.addTable()` sits beneath a header drawn beforehand at y 3.7. That header has two parts: the title "Key Financials & Valuation" in bold 14pt Arial, and an accent bar in the company's brand color starting at x 0.3, drawn as a rectangle:

```javascript
slide.addShape(pptx.shapes.RECTANGLE, {
  x: 0.3, y: 3.7, w: 0.08, h: 0.25, fill: { color: 'E31937' }
});
```

This ordering for the bottom-left quadrant of a 4:3 slide is the PptxGenJS example in fsi-strip-profile, from Anthropic's investment-banking plugin in the anthropics/financial-services repository.